# Design note: passing MCP resources to the Claude API

**Requirement.** Our application reads resources from a Model Context Protocol (MCP) server. Some go directly into a message to Claude, and others are uploaded as files.

**Connection choice.** The MCP connector's `mcp_servers` parameter (beta) fits remote servers accessible by URL when tool support is the only need. Resources fall outside that case, as do prompts, local stdio servers and finer control over the connection. We therefore manage the MCP client ourselves and use the Anthropic SDK's client-side MCP helpers, which convert MCP types to Claude API types.

**Two conversions.** One helper makes a Claude API content block from a resource, ready to include in a message. The other makes a file object for upload. In Python these are `mcp_resource_to_content(resource)` and `mcp_resource_to_file(resource)`, imported from the same module as the tool and prompt helpers:

```python
from anthropic.lib.tools.mcp import (
    async_mcp_tool,
    mcp_message,
    mcp_resource_to_content,
    mcp_resource_to_file,
)
```

**Names in other languages.** Services written in another SDK language use these equivalents:

| Language | Resource to content block | Resource to file object |
| --- | --- | --- |
| TypeScript | `mcpResourceToContent(resource)` | `mcpResourceToFile(resource)` |
| C# | `BetaMcp.ResourceToContent(resource)` | `BetaMcp.ResourceToFile(resource)` |
| Go | `mcp.ResourceToBlock(resource)` | `mcp.ResourceToFile(resource)` |
| Java | `BetaMcp.mcpResourceContents(resource)` | `BetaMcp.mcpResourceFiles(resource)` |
| PHP | `BetaMcp::resourceToContent($resource)` | `BetaMcp::resourceToFile($resource)` |
| Ruby | `Anthropic::Mcp.resource_to_contents(resource)` | `Anthropic::Mcp.resource_to_files(resource)` |

**Naming differences to watch.** Go says "Block" where the others say "content". Java and Ruby use plural names, and Java also drops the word "To". A mechanical rename from the Python function names produces the wrong identifier in those three languages.